**Streaming thinking summaries on Claude Platform**

Streaming thinking summaries is a pattern for applications built on the Claude API that use thinking, the feature in which Claude reasons before it answers. The application streams the response and displays a summary of Claude's thinking as that summary arrives. The answer is shown afterward. Anthropic's Claude Platform documentation includes a thinking example titled "Streaming thinking summaries" that demonstrates this order: summary first, while it is arriving, and then the answer.